A freelance developer named Tomasz has agreed to deliver his first app on Atlassian Forge. He has an empty folder, a deadline, and little idea how to set up the project or get it shipped.

Atlassian Forge Skills, a plugin in the Claude marketplace, addresses both ends of his problem: scaffolding a Forge app, which means generating its starting structure, and deploying it. The plugin's listing names three items under that heading: templates, dev spaces and this command:

```
forge create
```

The plugin is a bundle of Forge-focused skills with Forge MCP configuration, and scaffolding and deployment are the first workflow in its description. Tomasz can install it from its marketplace page at https://claude.com/marketplace/plugins/atlassian-forge-skills.